A board-game café's rules helper holds three hundred rulebooks, each used as its own system prompt. Since nobody knows which games tonight's guests will pick, the developer plans to load all three hundred in advance at opening time.

That plan is best dropped. Loading a prompt early on the Claude API is called pre-warming: a `max_tokens: 0` request writes the prompt's opening portion, the prefix, to the prompt cache so that the next real request starts responding sooner. No output tokens are billed, but every distinct prefix is a ~1.25× cache write. Warming hundreds of prefixes on a guess means paying for all those writes whether or not anyone asks about the game, and the cost can exceed the latency saved.

Without any warm call, the first real question about a game writes that rulebook's cache entry when its system block carries `cache_control`.